A robotics lab runs a Model Context Protocol (MCP) server with a home-grown feature that the protocol does not standardize: previewing a batch of arm movements before running them. Tomasz, who maintains the server, has been announcing the feature to client authors in the team chat, and he would rather have the server declare it.

The `experimental` field of `ServerCapabilities` fits. In the MCP 2026-07-28 schema, `ServerCapabilities` is the object that describes what a server supports, and `experimental` holds the experimental, non-standard capabilities among them. The field is optional. Its shape is a map from string keys to JSON objects, written `{ [key: string]: JSONObject }`. Tomasz picks a key for his feature and gives it an object as its value:

```json
{
  "experimental": {
    "batchPreview": {}
  }
}
```

The key `batchPreview` is his own invention, not a name that MCP defines.